**Answers in Claude Code's Plugin recommendation dialog**

The **Plugin recommendation** dialog, which Claude Code shows after a CLI emits a `<claude-code-hint />` tag for an official-marketplace plugin, offers three choices. **Yes, install** installs the plugin at user scope. **No, and don't show plugin installation hints again** turns off future hint prompts for that user. The remaining choice is **No**, and giving no answer for 30 seconds counts as **No**.